**Q: MCP tunnel in a non-default workspace, programmatic access, Docker Compose. Any extra config?**

Two extra steps apply. The Tunnels API authorizes against the workspace memberships of the service account behind your federation rule. When the tunnel lives in a workspace other than the organization's default, add that service account to the workspace, and pass the workspace ID when you deploy. The setting depends on the deployment tool:

| Deployment | Setting |
| --- | --- |
| Docker Compose | `ANTHROPIC_WORKSPACE_ID` |
| Helm | `api.wif.workspaceId` |

Programmatic access here means the tunnel stack authenticates through Workload Identity Federation with a rule scoped to `workspace:manage_tunnels`. MCP tunnels on Claude Platform are in research preview.